**Worked example: reading a reprice preview from the TRES Finance swap skill**

Before it alters any data, `tres-asc845-swap-reprice-skill` (from the TRES Finance plugin for Claude Code) has Claude present a plan for repricing swap inflows under ASC 845. The plan comes from the orchestrator script's stdout summary and/or the plan JSON. The skill's sample layout has one row per transaction:

```
TX Identifier | Outflow Total | Inflow Before | Inflow After | Adjustment
--- | --- | --- | --- | ---
0xabc... | $1,234.56 | $1,230.00 | $1,234.56 | +$4.56
0xdef... | $5,678.90 | $5,670.00 | $5,678.90 | +$8.90
```

In the first row, the inflows were worth $1,230.00 against outflows of $1,234.56, so an adjustment of +$4.56 brings the two sides level.

Claude also reports aggregate stats. If these two rows were the whole run, the figures would be:

- Total transactions affected: 2
- Total outflow fiat: $6,913.46
- Total inflow fiat (before): $6,900.00
- Total inflow fiat (after): $6,913.46
- Net clearing account residual: $13.46 before, $0 after

The last stat cannot be read from the table. It is the count of already manually priced subtransactions being overwritten. That number matters because the skill flags such subtransactions yet still replaces their values, which happens only after the user has confirmed the batch.

The $0 in a preview is the expected outcome. Once the changes are applied, the skill's closing step has Claude re-query the subtransactions and aggregate them again to confirm that the clearing account nets to zero.